An e-commerce analytics vendor sends every customer's Claude API requests through a single workspace. Some customers are now applying to Anthropic for zero data retention (ZDR), and a backend developer needs to treat approved ones differently from the rest.

Claude Platform handles this with two workspaces. When end customers (the vendor's customers) apply to Anthropic directly, the vendor needs one workspace with ZDR for the end customers that Anthropic approved, and one with 30-day retention for all others. The vendor creates and tests both.

The routing rule follows from approval. Until Anthropic approves an end customer, all of that customer's requests to the models that the vendor's terms cover go through the workspace with 30-day retention. A customer whose application is still in review stays there too.